Halfway through a refactoring session in Claude Code, a game developer notices that Claude reran a blocked command outside the sandbox. He would rather stop those second attempts now, and he doesn't want to open and hand-edit a JSON file to do it.

The `/sandbox` command in Claude Code covers this. He types `/sandbox`, goes to the **Overrides** tab, and selects **Strict sandbox mode**. That choice turns off the retries in which Claude runs a command outside the sandbox with the `dangerouslyDisableSandbox` parameter. These retries are allowed by default, because the setting that governs them, `sandbox.allowUnsandboxedCommands`, defaults to `true`. Strict mode doesn't confine everything: commands matching a `sandbox.excludedCommands` entry can still run unsandboxed, and commands he types himself at the `!` shell-mode prompt run outside the sandbox in most sessions.